Five minutes is the time it takes to open an account at the European neobank bunq, according to Anthropic's customer story about the bank, which contrasts this with a process that once lasted days and involved paperwork and branch visits. The rapid onboarding rests on automated verification processes, and bunq automates them with Claude.